**Q: What did IDC's CEO say about why the company put Quanta in Claude?**

Lorenzo Larini, CEO of IDC, said in Anthropic's October 28, 2026 article: "We brought IDC Quanta into Claude because that's where many of our customers already work." IDC Quanta is IDC's technology intelligence platform. Larini gave the example of assessing the impact of a competitor's acquisition, which he said used to take a market intelligence professional hours of pulling multiple reports, synthesizing findings and producing an executive-ready brief. With Claude, he said, that person can "get a board-ready analysis in minutes, grounded in IDC's research and more than 15 billion data points."